An office administrator at a veterinary clinic has a three-section job ad on file that the clinic has reused for years. She wants a new ad for a receptionist and worries that she will get back a much longer document in a different layout.

Anthropic's small-business plugin addresses this in the job-post-builder skill. The skill has a reference layout, `job-post-structure.md`, but its `gotchas.md` file tells Claude not to silently expand a user's existing format to match it. The file's bad example turns a 3-section post into a 7-section post without asking.

Claude is to map the existing format against the reference, identify the missing sections, and ask one question. The file words it this way, with JD meaning job description: "Your existing JD has X and Y — want me to add Z, or keep your current format?" The reason given is that the user's format is the source of truth.